An engineering manager at a robotics startup insists that an admin asked for an extra capability on her team's custom role in Claude. Yusuf, who handles internal tooling, wants to confirm that the request was made and was not later withdrawn.

The Claude Compliance API feed, `GET /v1/compliance/activities`, records this as `rbac_role_grant_updated`: an admin requested a capability grant for an RBAC (role-based access control) custom role, or removed it.

```
GET /v1/compliance/activities?activity_types[]=rbac_role_grant_updated
```

`action` is `"requested"`, `"removed"` or `"unspecified"`. `grant_type` gives the type of capability grant, and `role_id` identifies the role. The activity records only the admin's change to the role. Whether the grant is currently in effect is reported separately, so a `"requested"` record lets Yusuf say that the admin asked, but not that the team has the capability now.